**`timeout_error` or `stop_reason: "server_timeout"`**

A long request to Claude's beta Messages API that runs out of server time can finish in two ways. The ordinary result is a `timeout_error`. A response with `stop_reason: "server_timeout"` comes back instead when the request turned on `resumption` (pausing the turn at a limit), provided there is new output and the server can stop the work cleanly. Clients that use `resumption` can match their own timeout to the server's limit, which is set in minutes by `server_timeout_minutes`.

```json
"resumption": {"type": "enabled"},
"server_timeout_minutes": 45
```